**Test plan: a Python currency bot that must call its tool on Claude Opus 5.6**

The bot answers exchange-rate questions through one tool, `get_rate`. Claude Opus 5.6 returns a 400 for `tool_choice` `any` and `tool`, so the bot cannot force the call. It sends `auto`, includes "Use the get_rate tool to answer" in the prompt, marks the tool `strict: true`, and retries. This is the Python SDK code under test:

```python
def ask(client, model, tools, messages, attempts=3):
    for _ in range(attempts):
        with client.messages.stream(
            model=model,
            max_tokens=1024,
            tools=tools,
            messages=messages,
            tool_choice={"type": "auto", "disable_parallel_tool_use": True},
        ) as stream:
            message = stream.get_final_message()
        if message.stop_reason == "tool_use":
            return message
    raise RuntimeError("no tool call was made")
```

**Case 1: text-only reply.** Stub a response with no tool call and expect another attempt. Under `auto` Claude chooses whether to call a tool, so this outcome is legitimate. The same holds when `tool_choice` is left out, because `auto` is the default.

**Case 2: flag placement.** Assert that `disable_parallel_tool_use` is a key of the `tool_choice` object. With it, a response holds one call at most.

**Case 3: flag removed.** If someone deletes the flag, Claude may request several calls in one response. The handler should then process every `tool_use` block and not just the first.

**Case 4: arguments.** With `strict: true` on `get_rate` and a `stop_reason` of `tool_use`, the arguments should conform to the tool's schema. For any other stop reason, confirm that the tool never runs.

**Case 5: exhaustion.** Three replies without a call must raise the error.